**Who decides whether an incoming demand letter becomes a new matter, Claude or me?**

You do. Making the matter-creation call is listed among the things that the `demand-received` skill does not do. The skill, which triages inbound demand letters in Anthropic's claude-for-legal litigation-legal plugin, surfaces a recommendation, and the user decides.

The recommendation appears in the portfolio cross-check part of the triage document, where the choices are new matter, add to existing, link via `related_matters`, or standalone inbound. If you confirm that a matter should be created, Claude then hands off to `/matter-intake` with fields pre-populated from the triage.